# Troubleshooting: AI Output That Misses What You Are Building

**Symptom.** You ask Claude or another AI assistant for help on a product, and the result doesn't fit. It assumes a different stack from yours, proposes work too large for your team or timeline, or takes over a decision you meant to keep.

**Where to look.** Claude Academy's course "AI Fluency for builders" points upstream: most AI failures trace back to failures of description, discernment or diligence made earlier. Those are three of the four interconnected competencies in the 4D Framework, which anchors every lesson of the course. The remaining one is Delegation. "Most" is the course's word, so an earlier lapse is the likely cause and not the only possible one.

**Check the context you supplied.** The course teaches a reusable context document called a builder brief. A builder gives it to AI when any project begins, as a way of onboarding the AI collaborator. Compare what you told the assistant with the areas a brief should cover:

| Area of the brief | Question to ask yourself |
|---|---|
| Product and audience | Did I say what I am building and who it is for? |
| Role | Did I state my role and what I own? |
| Constraints | Did I give team size, stack, timelines and non-negotiables? |
| AI involvement | Did I say where I want AI involved and where I don't? |

**Fix.** If you have no brief, write one and paste it into future sessions. If you have one and a row above is unanswered, add the missing material to the brief itself so that it carries over the next time you reuse it.